**Two bugs and time for one: deciding the order**

Imagine two defects in code that calls the Claude API on a preserved-thinking model such as Claude Fable 5.1. The first rewrites sent history at turn 2, and no conversation escapes it. The second strikes at turn 30 and affects a tenth of conversations. Because all thinking blocks after an edit become invalid, conversations that break near their start give up more reasoning than those that break near their end. The turn-2 defect is repaired first. The quantity being compared is called turns of reasoning lost.